**Q: I've always assumed a trial "sponsor" has to be a drug or device company. Is that how the protocol template in Anthropic's clinical-trial-protocol skill uses the word?**

No, its definition is broader. `FDA-Clinical-Protocol-Template.md`, part of the clinical-trial-protocol skill in the anthropics/healthcare GitHub repository, says: "Sponsor means an individual or pharmaceutical or medical device company, governmental agency, academic institution, private organization, or other organization who takes responsibility for and initiates a clinical investigation."

Companies are one option on that list, alongside individuals, government agencies, academic institutions, private organizations and other organizations. What makes any of them the sponsor is taking responsibility for the clinical investigation and initiating it. The definition appears on the title page, under the field for the Investigational New Drug (IND) or Investigational Device Exemption (IDE) sponsor.